**Denying or prompting on artifact reads in Claude Code**

To block Claude Code from reading artifacts (the pages published on claude.ai by the Artifact tool), or to be asked before each read, the rule has to cover one of two hosts: `claude.ai` or the content host `*.claudeusercontent.com`. Listing only the tool name `WebFetch` under deny or ask has no effect on these reads from v2.1.268 onward. A blocked read tells you which rule was responsible. Use a WebFetch `domain:` rule, either `WebFetch(domain:*)` or the narrower one here:

```json
{
  "permissions": {
    "deny": ["WebFetch(domain:claude.ai)"]
  }
}
```